The token argument in a PHP request to Claude Platform is spelled in camelCase, `maxTokens`, and messages are arrays with `role` and `content` keys. Below, Claude Opus 5.6 receives one user message through the Messages API, and its reply is printed from `$message->content`.

```php
<?php

require 'vendor/autoload.php';

use Anthropic\Client;
use Anthropic\Messages\Model;

$client = new Client();
$message = $client->messages->create(
    model: Model::CLAUDE_OPUS_5_6,
    maxTokens: 1024,
    messages: [['role' => 'user', 'content' => 'Write a product tagline']],
);
print_r($message->content);
```

Two Composer packages are installed for this, Guzzle and the Anthropic PHP SDK: `composer require "anthropic-ai/sdk" "guzzlehttp/guzzle:^7"`.